**Q: Does Claude Sonnet 5 start at a different effort in Claude Code than through the API? And how much do I lose going one notch lower?**

It starts at the same level in both. Claude Sonnet 5's default effort is `high` on the Claude API and in Claude Code. Effort governs how many tokens the model spends on a response, and `high` suits complex reasoning, coding and agentic tasks where quality counts for more than speed or cost.

One notch down is `medium`, the cost-saving step from the default. For a reference point, Claude Sonnet 5 at `medium` is comparable to Claude Sonnet 4.6 at `high`. In a Messages API request, you select it with `output_config`:

```json
{"model": "claude-sonnet-5", "output_config": {"effort": "medium"}}
```